review-document is included in the GC AI plugin for Claude, which works in a user's GC AI legal knowledge base. It reviews one or more documents against a GC AI playbook and then summarizes the findings. The plugin's Claude marketplace listing says review-document is meant for cases where the user wants a contract or document checked, redlined, or run through a review playbook.